**The fictional alert channel in Anthropic's On-Call Kit**

Anthropic's GitHub repository anthropics/oncall-kit holds the On-Call Kit, a reference implementation for putting Claude in a team's incident channel. In the kit's design, Claude investigates when an alert fires and posts a first-pass diagnosis with a link behind every claim. A human decides what to do, and Claude then watches the fix land and writes down what was learned. The README states that the kit is not maintained and does not accept contributions.

One file in the repository, `test-fixtures/corpus/alerts-channel.md`, reads like an export from a working team's chat, but it is invented. Its heading says so directly:

```
# #ci-alerts scrollback (FICTIONAL — test fixture)
```

A test fixture is sample data prepared for testing, and a scrollback is the history of messages in a channel. This fixture imitates the history of a channel called #ci-alerts. Nearly every line records an alert firing on a given date, and most of those lines point to an incident thread by an INC number. The entries run from 2026-05-05 to 2026-07-05 and use alert names such as `mq-depth`, `runner-capacity`, `ci-failure-rate` and `deploy-error-rate`.

None of these alerts, incident numbers or dates describe real events. An entry saying that `cert-expiry` fired on 2026-06-03 and led to thread INC-2045 is made-up sample data, and it reports nothing about an actual outage. Like the README, the file carries a "Copyright 2026 Anthropic PBC" notice and the Apache-2.0 license identifier.